A 400 `invalid_request_error` on the Claude API after switching from `claude-opus-5` to `claude-fable-5-2` can come from the data retention setting. Claude Fable 5.2 needs data to be retained for 30 days, and requests from an organization or workspace without that retention are rejected. The difference affects organizations on a legacy zero data retention arrangement, called Legacy ZDR: it permits Claude Opus 5, but Claude Fable 5.2 is available under it only with Anthropic's express authorization.